**Keeping setup promises deliverable in ip-legal**

So that a new user is not promised capabilities that the other skills lack, Claude is instructed to verify first which skills the plugin really contains and only then offer them. The check matters at the end of setup, when Claude suggests what to try next with the user's IP work. This verify-before-offering rule is written into the cold-start-interview skill of the ip-legal plugin, which Anthropic publishes in its claude-for-legal repository.